Amara runs the servers for a regional newspaper. Some commands she wants stopped outright, while for others a visible reminder is enough and the work should carry on.

The hookify plugin (anthropics/claude-plugins-official) covers both needs with one frontmatter field in each rule file. A rule can block an operation, which prevents execution, or it can warn, which shows the rule's message but allows the operation. She sets `action: block` or `action: warn` alongside the other fields. To prevent `chmod 777` from running, she writes:

```markdown
---
name: block-chmod-777
enabled: true
event: bash
pattern: chmod\s+777
action: block
---

Don't use chmod 777 - it's a security risk. Use specific permissions instead.
```

For a reminder about leftover debug logging, she would use `action: warn` in that rule, so the message appears and the operation still goes ahead.